**Comparison: The Two Skills in the JuzPost Plugin for Claude**

JuzPost is described in its Claude marketplace listing as a social media scheduler that is free, with low-cost paid plans. The plugin, JuzPost - Social Media Scheduler, includes two skills, meaning named components that each take on one area of work. They are called setup and social-media-scheduler, and they answer different needs.

| | setup | social-media-scheduler |
|---|---|---|
| Subject | The connection to JuzPost and access to its tools | Social media posts |
| Main actions | Connects or reconnects JuzPost and picks the workspace | Drafts, schedules and publishes posts with JuzPost |
| Other described behavior | Answers "what can JuzPost do" | Confirms with the user |

Troubleshooting sits with setup. Four kinds of problem with the JuzPost tools are assigned to it: sign-in problems, a disconnected connector (the part of the plugin that links to JuzPost), workspace problems and access problems. A user who cannot sign in, or who needs the workspace picked, is in this skill's territory.

Content work sits with social-media-scheduler. The skill takes a post through drafting, scheduling and publishing, and a confirmation step with the user is built into its description. It reaches eleven platforms: WordPress, Tumblr, Threads, Bluesky, Pinterest, LinkedIn, X, TikTok, Facebook, Instagram and YouTube. A user asking for an Instagram post to be drafted and scheduled is making a request that this skill covers.